Just before merging a change to an embedded controller's firmware, Wei sees that Claude's last commit rewrote some timing logic. The required review check has passed, but he can't tell whether anything examined that commit.

The check run's title answers the question. When the **Skip reviews of Steward's own pushes** switch is on, Code Review can skip pushes from PR Steward, the Claude feature that commits fixes to pull requests. A skipped push gets a check run titled **Code review skipped: PR Steward's own push**. A required **Claude Code Review** check still passes in that case, so a pass alone doesn't show that the commit was reviewed.

Wei finds that title on his pull request. To have Code Review look at the skipped commits, he posts this comment:

```text
@claude review
```